**Q: Once the decider allows a hostname, srt-proxy connects to whatever IP it resolves to, even an internal one. Have I got that right?**

No. srt-proxy, the standalone proxy of Anthropic's Sandbox Runtime, checks addresses after its decider process allows a request. Before dialling an allowed hostname, it resolves the name once and drops loopback, link-local and metadata addresses, the host's own addresses, and the private ranges `10/8`, `172.16/12`, `192.168/16`, `100.64/10` and `fc00::/7`. It then dials the address that passed the check. A target that resolves only to addresses the proxy may not dial gets 403 `address_not_allowed`.

There is one exception. With `--parent-proxy`, which sends allowed requests through another proxy, that check is the parent's job, so the parent must block private addresses.